`session_id` is the only piece of state in the Managed Agents MCP server quickstart (`managed-agents/mcp-server-typescript` in Anthropic's claude-quickstarts repository). The `create_session` tool returns it. The frontend Claude, meaning the one in the chat client that calls the MCP tools, holds the value and passes it to every later call. The MCP server itself is stateless.